**`disableAutoUpdates` and the Cowork workspace download in Claude Desktop**

`disableAutoUpdates`, a managed configuration key for Claude Desktop, took on a second role in v2.26454.0, released on 2026-10-06. From that release it also decided when Cowork's workspace is downloaded. Unless the key is `true`, the download happens in the background instead of at the first task. With `disableAutoUpdates` set to `true`, the background download does not apply, and the workspace is downloaded at the first task.